Saved environments became the home of environment variables for Code in Claude Desktop v2.31226.0 (2026-10-08). With that change, "This computer" started clean. Variables that had existed machine-wide were copied into the environments created for the user. The session's Environment card showed which saved environment the session had started from.